**Q: My TypeScript Agent SDK worker has its own `CLAUDE_CONFIG_DIR` and leaves `'user'` out of `settingSources`. It no longer accepts messages from sessions that run under a different config directory. How do I get that back?**

Opt in through `settings`. Version 0.3.349 of the Claude Agent SDK for TypeScript changed sessions that meet both conditions, `CLAUDE_CONFIG_DIR` set and `settingSources` without `'user'`, to refuse messages from another config directory's sessions.

The exception is a session whose `settings` has `crossSessionInbound: 'accept'`:

```ts
const settings = { crossSessionInbound: 'accept' };
```

Pass that as the worker session's `settings`, and this refusal no longer applies to messages from sessions in other config directories.